A production scheduler is told only that a customer's delivery date is "unclear." She needs to see which dates the customer actually wrote and where, and whether the gap is large enough to affect the shop floor.

The ambiguous register in the `customer-inquiry-intake` skill, part of Anthropic's Claude for Manufacturing plugin, supplies that. It lists fields where two sources disagree. Each entry records the line, the field, every value found with its source, and why the difference matters. The skill's registers reference gives this example:

> Required delivery: 3 November on page 1, "week of 10 November" on page 2. A week decides whether current shop load can absorb it.

Both dates appear with their page numbers, and the last sentence states the consequence. The decision between the values usually falls to the estimator.